**Ticket: Remove Client-Side Compaction From Three Claude Agents**

**Background.** Our Python, TypeScript, and Ruby agents all run on the Claude SDK tool runner (beta), which manages the tool-calling loop against the Messages API. Each one shrinks long conversations through the runner's old client-side compaction option. That option no longer exists from Python SDK 1.0.0, nor in the TypeScript and Ruby releases that send API version `2026-10-21`. Our dependency upgrade crosses all three lines.

**Replacement choices.** The runner supports two ways to compact, and each has its own beta.

1. Server-side compaction uses the beta `compact-2026-01-12` and a `compact_20260112` edit in `context_management`.
2. On-demand compaction happens when our code asks for it and uses the beta `compact-2026-09-04`.

**Tasks.**

- *Python triage agent:* compact after each finished batch of tickets. Require `anthropic` 1.7.0 or later, enable `compact-2026-09-04`, and call `compact_before_next_turn()`.
- *TypeScript chat agent:* compact when the user changes topic. Require `@anthropic-ai/sdk` 0.127.0 or later, enable `compact-2026-09-04`, and call `compactBeforeNextTurn()`. This agent streams its replies, and the runner supports streaming, so it stays on the runner.
- *Ruby reporting agent:* move to server-side compaction with `compact-2026-01-12` and the `compact_20260112` edit.

**Before merging.** Confirm that the model and platform behind the Python and TypeScript agents support on-demand compaction. They are named under Availability at `https://platform.claude.com/docs/en/build-with-claude/compaction-on-demand`.

**Acceptance criteria.** No reference to the client-side option remains in any repository. The two on-demand agents enable `compact-2026-09-04` for their compaction calls, since `compact-2026-01-12` is the beta for the server-side method.